Before joining a hands-on session, a freelance consultant notices that the agent will run shell commands and write files. She asks whether it could touch anything on her laptop. In Anthropic's StockPilot workshop from Code with Claude 2026, her deployed agent runs elsewhere.

The agent executes in a Claude Managed Agents (CMA) sandbox, an isolated container created per session. The uploaded inventory CSVs sit at `./data/` inside it, and the container has no access to her machine. Within the sandbox the agent has `agent_toolset`, which provides Bash, file read and write, and Task. She can see what it did by opening the session in the Console, which shows every tool call, every Bash command run in the sandbox, and the skill files loaded.